Each latency lever in `/claude-api latency-optimize`, that is, each technique the claude-api skill's workflow can apply to shorten a wait, names its row in the skill's list of live sources. Facts that can change (availability, parameters, headers, limits and prices on the Claude API) are taken from a page fetched in the current session. Memory and the workflow's own guide are not accepted for these facts, and a fetched page wins when it disagrees with the guide.